**Availability of the February 24, 2026 Cowork plugin release**

Anthropic's February 24, 2026 release for Cowork and plugins split availability into two groups. Every user experience update for plugins was made available to all Cowork users. Three other features were offered to admins on Team and Enterprise: company branding, provisioning, and MCP controls, where MCPs are the connectors that link Claude to outside tools.